# Code review: cloud variants of a Claude workspace archive script

The change under review adds Google Cloud and AWS support to a bash script that calls Archive Workspace, a beta method of the Claude API's organization API.

**Comment 1: the Google Cloud branch uses the wrong credential.** The draft sends this header to `claude.googleapis.com`:

```bash
-H "Authorization: Bearer $ANTHROPIC_API_KEY"
```

On Google Cloud (Anthropic managed), the bearer token is a gcloud access token. Please use this request:

```bash
curl https://claude.googleapis.com/v1/projects/$ANTHROPIC_GOOGLE_CLOUD_PROJECT/locations/global/claudeOrganization/invoke/v1/organizations/workspaces/$WORKSPACE_ID/archive \
    -X POST \
    -H 'Content-Length: 0' \
    -H 'anthropic-version: 2026-10-21' \
    -H "Authorization: Bearer $(gcloud auth application-default print-access-token)"
```

**Comment 2: the AWS branch copies that same bearer header.** A request to Claude Platform on AWS is signed with SigV4 instead. Curl's `--aws-sigv4` and `--user` options handle the signing, and the command also sends the `x-amz-security-token` and `anthropic-workspace-id` headers:

```bash
curl https://aws-external-anthropic.$AWS_REGION.api.aws/v1/organizations/workspaces/$WORKSPACE_ID/archive \
    -X POST \
    -H 'anthropic-version: 2026-10-21' \
    --aws-sigv4 "aws:amz:$AWS_REGION:aws-external-anthropic" \
    --user "$AWS_ACCESS_KEY_ID:$AWS_SECRET_ACCESS_KEY" \
    -H "x-amz-security-token: $AWS_SESSION_TOKEN" \
    -H "anthropic-workspace-id: $ANTHROPIC_AWS_WORKSPACE_ID"
```

**Comment 3: failures lose their detail.** The draft reports every error with one line:

```bash
echo "archive failed"
```

Archive Workspace defines two specific error codes, and both appear in the response body at `error.details.error_code`. The code `storage_attached_during_archive` arrives with HTTP status 409, and `sandbox_egress_restricted` arrives with HTTP status 403. The script should print the status together with that value so that an operator can tell the cases apart. It also needs a default branch, since the endpoint can return the Claude API's general HTTP errors in addition to those two codes.